**Getting the browser extension onto devices**

Before Claude Desktop on third-party (3P) can work in a person's own browser, that browser needs Anthropic's extension. An admin who prefers to roll it out centrally uses Chrome's management policies. Otherwise each person, working in Google Chrome or Microsoft Edge on a macOS or Windows device, gets it from the Chrome Web Store, where the extension to install is Claude in Chrome. Only organizations that the Enterprise Admin Console manages can use it with 3P.